A filter menu is the last unfinished piece of an admin panel for a recipe-scaling tool that calls the Claude Messages API. The menu is meant to sort records of Anthropic staff views by motive, and the developer has guessed at options such as "product research" and "sales follow-up".

Those guesses do not match how Access Transparency works. This feature, available to eligible customers, writes an `anthropic_access` activity to the Compliance API Activity Feed whenever an Anthropic employee views covered content. Such access happens for two purposes only: safety review and incident response. Every human access also takes place under a published reason code, so there is a defined set of reasons to build on.

The developer should drop the invented options and base the menu on Anthropic's published reason codes.